Suppose you run dozens of workspaces and want a script, instead of manual clicks, to handle the Amazon S3 bucket that holds their Sealed Safety Data. The script cannot do everything, because the setup file is only obtained from the Claude Console. Most other steps can be automated, including registering, checking, and attaching the bucket. The tool for those steps of Enterprise Frontier Safeguards (beta) customer-owned storage is the Admin API.